An Interest Group, the Model Context Protocol (MCP) community's format for discussing and collecting problems, has an activity expectation under SEP-1302, a proposal created on 2025-08-05. The group should have at least one substantive thread or conversation per month, and/or a live meeting attended by 3 or more unaffiliated individuals. Because the two are joined by "and/or", a group can satisfy the expectation through either one or through both.